**Command reference: rolling back two Kubernetes environments**

A self-hosted Claude Managed Agents cluster can have several environments, each with its own namespace, Helm release name and sandbox values file. Some rollback commands run once, and others repeat for each environment. The example has two namespaces, `cma` and `cma-research`.

**Once: find the server Deployment.**

```bash
server=$(kubectl -n cma-server get deployment -l anthropic.com/role=server -o jsonpath='{.items[*].metadata.name}')
echo "$server"
```

Blank output calls for checking which cluster `kubectl` points to.

**Per environment: stop sandboxes.** The dispatcher manages sandboxes, so it stops before the sandbox pods are deleted. Only the namespace after `-n` changes.

```bash
for ns in cma cma-research; do
  kubectl -n "$ns" scale deployment cma-dispatcher --replicas=0
  kubectl -n "$ns" wait --for=delete pod -l anthropic.com/role=dispatcher \
    --field-selector=status.phase=Running --timeout=2m
  kubectl -n "$ns" delete pod -l anthropic.com/role=sandbox
done
```

**Once: stop the servers.** The wait has a 90-second timeout.

```bash
kubectl -n cma-server scale deployment/$server --replicas=0
kubectl -n cma-server wait --for=delete pod -l anthropic.com/role=server --timeout=90s
```

**Once: deploy the old server chart.** This happens from the old archive's top directory in a second terminal, with the migration log read in the first. Nothing below runs until Helm succeeds.

**Per environment: deploy the old sandbox chart.** Three arguments differ between environments: release name, namespace and values file. The second line assumes a release named `cma-research` with its own file.

```bash
helm upgrade cma kubernetes/chart --namespace cma -f cma-values.yaml --wait
helm upgrade cma-research kubernetes/chart --namespace cma-research -f cma-research-values.yaml --wait
```